**The ten-second wait for local MCP servers in SSH remote sessions**

Up to ten seconds can pass before the first message of an SSH remote session goes out, while the local MCP servers that the user added under **Settings > Developer** are set up. This applies to Claude Desktop 4.4212.0 or later with the device's OpenSSH client, and the status shown is `Setting up your MCP servers on <host>…`. If Claude Code's engine doesn't receive them in time, the user lets Claude finish responding and only then resends. The notice reads `This message went without your MCP servers. If you need them, send it again once they're connected.`